A junior lawyer has a problem of space. The renewal clause he needs to mention is a long sentence with conditions, and his note to the budget owner has little room left. Trimming the quotation looks tempting.

The stakeholder-summary skill in the commercial-legal plugin of Anthropic's claude-for-legal repository caps summaries at under 200 words and requires clauses to be quoted as full conditional sentences. When the full quote doesn't fit, its instruction is to paraphrase, not truncate.

The skill illustrates this with a clause that reads "Except as expressly provided in the Order Form, renewal of promotional or one-time priced subscriptions resets to list price". It calls "For promotional pricing, renewal resets to list" a fair paraphrase. It rejects "renewal resets to list" because that wording promotes the exception to the rule.